A pharmacy chain's store-hours bot needs brief answers, so its developer tried to switch reasoning off on a newly chosen Claude model. The Claude API replied with a 400 `invalid_request_error`:

```text
"thinking.type.disabled" is not supported for this model. Use "thinking.type.adaptive" and to minimize thinking, set "output_config.effort" to "low".
```

This wording identifies a model that always thinks. Trying `"between_tools"` next would not help: the same message returns with that name in place of `disabled`. Two routes remain. The bot can stay on the model, drop the `thinking` field from the request and lower effort, for example with `"output_config": {"effort": "low"}`, which minimizes thinking without removing it. Or it can move to a model that can turn thinking off, such as Claude Haiku 5.5, which takes `{"type": "disabled"}` at `high` effort or lower.